The plant setup page in Anthropic's claude-for-manufacturing plugin accepts the floor layout because the layout holds neither a rate value nor an email address. Within the plant profile, the layout is placed inside the `## Plant context` block, following the profile's other sections, and each site gets its own. The floor layout contract names each of these sections with the pattern `### Floor layout - <site>`.